Signing up at console.anthropic.com is free, and it is the route offered to developers who have no Claude API key yet. That key is needed before using any of the starter projects that Anthropic collects for building applications on the Claude API. The requirement and the sign-up address both appear in the README of Claude Quickstarts, the GitHub repository anthropics/claude-quickstarts.